**Troubleshooting: "Where do I sign Anthropic's DPA?"**

*Symptom.* You use Claude and are looking for the step where you sign Anthropic's Data Processing Addendum (DPA), or you want to know whether Standard Contractual Clauses (SCCs) come with it.

*Most likely explanation for commercial customers.* Accepting Anthropic's Commercial Terms of Service is how the DPA gets accepted. If you accepted those terms, you accepted the DPA at the same time. The SCCs accompany the addendum: the DPA with SCCs is incorporated into the Commercial Terms of Service automatically.

*Check 1: the product type.* The explanation above is about Anthropic's commercial products, such as Claude for Work and the Claude API. Claude Free and Claude Pro belong to the other category, consumer products, and Anthropic handles those in separate guidance. A Claude Pro subscriber should not treat the commercial DPA explanation as the answer to the question.

*Check 2: the access route.* Confirm whether you reach Claude through a third-party platform or service provider. Use of Claude by that route is governed by the terms of service of the third-party platform, so those are the terms to read for that use.

*Example.* An administrator at a company on Claude for Work asks a colleague how to sign the DPA. The company accepted Anthropic's Commercial Terms of Service, and Claude for Work is a commercial product. The colleague answers that the company accepted the DPA, which comes with SCCs, when it accepted those terms. Should the company also use Claude through a third-party service provider, that particular use falls under the third party's terms of service.